Two automations at a hotel chain adjust the same Slack channel's Claude settings overnight. Now and then one fails with `409` and no error code. The developer assumes that this status will catch every edit made since the job's last read.

The Claude Tag API, a beta for Claude Enterprise organizations only, uses it more narrowly. A `409` lacking a code means that something else changed or removed the resource while your request was running. The job should fetch the resource again, decide whether its change is still needed, and resend it if so.

A competing change that completes between your read and your write triggers no `409`, so the status can't serve as a detector of stale reads. When a `409` does include `error.details.error_code`, look up that code and handle it accordingly.